**My team is new to Claude Enterprise. Do people have to decide up front whether to open chat or Cowork?**

No. In the unified Claude experience for Claude Enterprise, which became generally available on October 23, 2026, chat and Cowork are one Claude on web, desktop, and mobile. Team members no longer pick between the two before they start working. The same conversation can hold a quick question or a full project that someone hands over to Claude, so nobody has to judge the size of a task in advance just to choose the right starting point.